# Tracing one session: what sits on your host and what does not

This Python snippet creates a Claude Managed Agents session that targets a `self_hosted` environment (beta), given a `client`, an `agent_id`, and an `environment_id`:

```python
session = client.beta.sessions.create(
    agent=agent_id,
    environment_id=environment_id,
)
```

Following the session shows where each piece ends up.

**The work item.** Anthropic enqueues the session. Your worker, the process that serves the environment's queue from your infrastructure, claims it.

**Memory stores.** The worker downloads the session's memory stores along with the agent's skills. Anthropic stores both, and the sandbox has a copy for the session. Operating memory stores this way means preparing the host, configuring sync, and dealing with conflicts and with stores that are read-only.

**Tool calls.** Claude runs on Anthropic's side and requests calls, which the worker executes locally. Those calls can include custom tools that the worker serves: tools you wrote, or tools taken from an MCP server inside your network. Inputs and outputs still travel to Managed Agents so that the model can receive the results.

**The transcript.** A session is a stateful resource. Its transcript persists until you delete it, and that holds when the tools ran on your own hardware.

**Retention status.** Local execution does not qualify the session for zero data retention (ZDR). Managed Agents sessions are not eligible, and the sole exception is self-hosted Managed Agents under Legacy ZDR. That exception names self-hosting of Managed Agents, meaning the whole service, as opposed to the sandbox alone.